**Q: What does `global` mean in the Bedrock ID for Claude Sonnet 5.6? We currently use a geography prefix and I figured I'd just reuse it.**

In `global.anthropic.claude-sonnet-5-6`, the ID for Amazon Bedrock's `bedrock-runtime` endpoint, the `global` prefix lets AWS route your requests worldwide. Keeping requests inside one geography requires that geography's prefix in the model ID.

Reusing your current prefix isn't guaranteed to work, though. Claude Sonnet 5.6 might not take the prefix you use with your existing model. Look up which prefixes Claude Sonnet 5.6 takes on Amazon Bedrock before you switch, and confirm that yours is one of them.